**Q: I run IT for our Slack. How do I get Claude into our repos and ticketing system, ideally for just one team's channel?**

Use Claude Tag connectors, plugins, and skills. In Claude Tag (Team and Enterprise plans), these are how you extend what Claude can reach, including repositories, ticketing systems, data warehouses, and custom tools. The configuration is done by an Owner or a Claude Tag admin, so you'll need one of those roles. It can be applied at three scopes: all of Slack, one workspace, or one channel. For your case, choose the single-channel scope and configure repository and ticketing access for that team's channel.